**Q: Zoom's Rivet JavaScript package only covers chatbots and Team Chat, right? My project is about meetings, so I assumed it wasn't for me.**

No, Meetings is one of its modules. According to the Rivet Reference Map, a reference file in the partner-built Zoom plugin for Claude (GitHub repository anthropics/knowledge-work-plugins), the TypeDoc module index of `@zoom/rivet` lists seven modules:

- Accounts
- Chatbot
- Meetings
- Phone
- Team Chat
- Users
- Video SDK

Chatbot and Team Chat are only two of the seven. The TypeDoc index is the package's module reference, and the map gives its address as https://zoom.github.io/rivet-javascript/modules.html, where you can check the list yourself.